A session picker must load quickly even for a project with hundreds of stored conversations. The Claude Agent SDK achieves this by looking only at each transcript's file stats and its beginning and end, with no API request and no subprocess involved. That is how `list_sessions()` works, the Python function for listing a project's past sessions that has shipped in `claude-agent-sdk` since version 0.1.51.